**I'd like average cost per request for each token type. Can I divide `amount` by `requests` on those rows?**

Not from that response. On `GET /v1/organizations/analytics/cost`, part of the Usage and Cost Analytics API (beta), a query that includes `group_by[]=token_type` or `group_by[]=cost_type` returns `"requests": null` in the `cost` object of every row. Either dimension alone is enough to cause it, so there's nothing to divide by.

Those two dimensions split cost by kind of charge and by kind of token, and they exist only on the cost endpoint. To get request counts, run a second query without them, or read `requests` from `GET /v1/organizations/analytics/usage`. Make sure your parsing code accepts a null in this field.